On a refusal, the `ant` CLI shows you everything the API sent back: the complete response body is printed. This is useful when a command fails while you connect a Google Cloud Storage bucket as customer-owned storage for Enterprise Frontier Safeguards, a Claude Platform feature in beta. Read the printed body from the `error` object down through `details`, and you reach the value to check, `error.details.error_code`.